An aquarium's exhibit-label writer reaches Claude through `AnthropicBedrock` in TypeScript. A health check reads the key from `client.authToken`, and a helper passes the same credential options to every cloud client. Both need attention in the v1 TypeScript platform SDKs, which pair with v1 of `@anthropic-ai/sdk` (API version `2026-10-21`).

A platform client now takes only its own platform's credentials. The AWS, Bedrock, and Foundry clients and `AnthropicVertex` throw an `AnthropicError` for a credential option they don't authenticate with, as `AnthropicGoogleCloud` already did. The doc comment on each constructor lists the options it rejects.

The health check should read `client.apiKey`, where `AnthropicBedrock` now keeps its key; v0 kept it in `client.authToken`. To have the AWS or Bedrock client sign with AWS credentials, pass `apiKey: null`, which now clears the key.